**We've been chatting about how to refer to Anthropic's built-in roles in our Terraform modules. The names are so much easier to read than IDs, so my plan is to save the name and match on it later. Those names are fixed, aren't they?**

They are not guaranteed to stay fixed. In the `anthropic_rbac_roles` data source of the Anthropic Terraform provider, `display_name` is the name of the RBAC Role. For a built-in role, meaning one that Anthropic provisions, it is Anthropic's name for the access that the role grants, and Anthropic may change that name. A match on a saved name could therefore stop finding the role. The provider's documentation says that to keep a lasting reference to a role, you should store its `id`.